Whenever a Claude Academy lesson puzzles her, a sales engineer named Dana opens another tab, pastes in the lesson text, and explains which course she is taking. The setup takes longer than the question.

Ask Claude, built into Claude Academy, lets her ask on the spot, and Claude may consider the page she is on and her course progress when it responds. On her company's Team plan, as on Enterprise plans, an owner must first turn on the Claude in Academy organization setting. She then signs in to Claude Academy with her account in that organization and does the following:

1. Click "Ask Claude," or press ⌘K on Mac or Ctrl+K on Windows.
2. Type the question.
3. Press Enter.

Answers are based on Academy lessons.